A campaign planner wants to try one creative in several states and assumes each placement needs another paid model review. It doesn't in the content moderation pipeline of the Claude Cookbook guide "Content policy enforcement with Claude". Claude extracts the fields once, and changing the placement context re-evaluates them with zero model calls:

```python
evaluate(
    active["rules"],
    fields,
    {"country": "US", "state": "CA", "channel": "display", "advertiser_tier": "managed"},
).explain()
```

In the guide's Python example, the same gambling ad fields gave BLOCK with `"state": "NJ"`. Rule `5.1_nj_gambling_helpline` fired because the disclaimer "Gamble Responsibly." didn't match `1-800-GAMBLER`. With `"state": "CA"` the decision was APPROVE, since that rule is out of scope there. The example is synthetic and doesn't represent real advertising requirements.